Developers on Jonas's team complain that the reports from their automated code reviewer are hard to act on. Comments don't say where a problem is or how much it matters, and nothing good is ever noted.

Four quality standards in the analysis agent template of `system-prompt-design.md`, a reference in Anthropic's plugin-dev toolkit for Claude Code plugins, cover these complaints. Jonas can place them in the agent's system prompt as written:

```markdown
**Quality Standards:**
- Every finding includes file:line reference
- Issues categorized by severity (critical/major/minor)
- Recommendations are specific and actionable
- Positive observations included for balance
```

A file:line reference names the file and the line number, so each finding points to its location. The three severity levels, critical, major and minor, separate serious issues from small ones. The template asks for positive observations for the reason it states: balance.